**Previewing the Ruby SDK repository's documentation**

A contributor who wants to preview the documentation while working on the Anthropic SDK for Ruby has a single command for it, shown here exactly as the contributing guide of anthropics/anthropic-sdk-ruby writes it, including the bracketed port setting of 8808:

```bash
$ bundle exec rake docs:preview [PORT=8808]
```

The rake task that this command invokes is named `docs:preview`.